**Q: CA's done. How do I get from there to the cert that the Claude MCP tunnel proxy serves, and when does it expire?**

Two OpenSSL commands, as in the MCP tunnels quickstart (research preview on Claude Platform). The first makes an RSA 2048 key and a certificate signing request (CSR) whose CN is your tunnel domain. The second signs the CSR with your CA, applying the extension file `data/tls.ext`, which you write beforehand. On macOS/Linux:

```bash
openssl req -newkey rsa:2048 -nodes \
  -keyout data/tls.key -out /tmp/server.csr \
  -subj "/CN=${TUNNEL_DOMAIN}"
openssl x509 -req -in /tmp/server.csr \
  -CA data/ca.crt -CAkey data/ca.key -CAcreateserial \
  -out data/tls.crt -days 90 -extfile data/tls.ext
```

`-days 90` gives `data/tls.crt` a 90-day life. The CA lasts far longer, since it was created with `-days 3650`.